Whether users grasp a skill's value and try it depends, Anthropic says, on its description in a README, documentation or marketing. A description of the skill's construction is marked as bad: "The ProjectHub skill is a folder containing YAML frontmatter and Markdown instructions that calls our MCP server tools." The better version tells users what they get done, such as complete project workspaces in seconds in place of 30 minutes of manual setup. "The Complete Guide to Building Skills for Claude" calls this principle "Focus on outcomes, not features."